**Switching an Anthropic API key off temporarily**

To take an API key out of use while keeping the option of restoring it, Anthropic's beta Organization API offers a pair of `POST` calls. Sending `POST /v1/organizations/api_keys/{api_key_id}/disable` leaves the key off until someone sends `POST /v1/organizations/api_keys/{api_key_id}/enable` for it. The first call is named Disable API Key, and the second, which reverses it, is named Enable API Key.